**Deciding whether to build on an MCP extension**

Before depending on a Model Context Protocol (MCP) extension, find its stage. Under the lifecycle accepted in SEP-3392 (created 2026-09-25), the stage is the directory that holds the extension's specification inside its `ext-<area>` repository. The repository name won't tell you, since one repository can contain extensions at several stages and keeps its name when a stage changes.

In all three stages below, changes are approved by an Extension Maintainer, meaning a maintainer listed in the repository's `MAINTAINERS.md`. What differs is which changes are allowed and when.

**If the path is `specification/experimental/<name>`, or the repository is named `experimental-ext-<name>`:** the extension is Experimental. It can change in any way, at any time, without notice, and the design may disappear altogether. Nothing is promised, so build on it only if you can discard the work.

**If the path is `specification/beta/<name>`:** the extension has passed an Extensions Track SEP, and real usage is welcome. Any change remains possible on Extension Maintainer approval alone, breaking ones included. Breaking changes are expected to be rare, and they are documented. Choose Beta when you can follow those changes and adapt to an occasional break.

**If the path is `specification/stable/<name>`:** the extension has passed a second Extensions Track SEP. Its protocol changes come only with the release of a new core protocol revision, which means behavior is fixed within a revision. This stage suits an implementation that needs predictable change points. Fixed within a revision is not the same as fixed forever, so check the extension again when you adopt a newer protocol revision.